Every time a new batch of samples arrives, a lab technician groups the cells from scratch and names each group. The work is slow, and the names drift from one study to the next. He asks whether a model could learn from cells that are already labeled and name the new ones.

That technique is reference mapping, also called label transfer. It takes a model pre-trained on annotated reference data and uses it to predict cell types in new, unannotated data, known as the query. The label transfer guide of the scvi-tools skill, part of the bio-research plugin in Anthropic's knowledge-work-plugins repository, defines it this way and says the approach is "faster than re-clustering and more consistent across studies." The guide carries it out with scANVI, a model in scvi-tools.